**Listing, assigning and unassigning team managers in Zoom Revenue Accelerator**

Seeing who manages a team, assigning managers and unassigning them are three operations in the Zoom Revenue Accelerator API that differ only in HTTP method:

```
GET    /zra/team/{teamId}/team_managers   ListTeamManagers
POST   /zra/team/{teamId}/team_managers   AssignTeamManagers
DELETE /zra/team/{teamId}/team_managers   UnassignTeamManagers
```

The names on the right are operation IDs. As the Zoom plugin's Revenue Accelerator reference in anthropics/knowledge-work-plugins shows, all three share the `team_managers` path beneath a given team, on base URL `https://api.zoom.us/v2`.